Support engineer Lina pastes customer bug reports into Claude Code all day. After hearing that copied text can hide characters a terminal never displays, she began retyping suspicious reports by hand.

Claude Code removes invisible Unicode characters from prompts, including tag characters, bidirectional controls, and zero-width spaces. A terminal draws these as nothing, so pasted text could otherwise carry instructions Lina never sees. The removal happens when she presses Enter, before anything is sent. It covers the prompt itself and the contents of any collapsed pasted-text reference that the prompt includes, so a report shown in collapsed form is cleaned too.

Two groups of characters are kept: the joiners that Persian and Indic scripts write, and the selectors inside emoji sequences. A report from a customer writing in Persian therefore keeps its joiners.